**Replacing a hand-built usage tally**

Every month, an enablement lead at an insurance broker asks staff to log what they used Claude for. He sorts the replies into categories in a spreadsheet and estimates a cost for each. The process takes days and relies on memory.

Smart reports on Claude Enterprise do this work from the transcripts themselves. After an Admin or another eligible role picks the scope (team, time range, products, focus areas and custom questions), Claude reads a sample of transcripts in that scope. It groups them into workstreams and types of outputs, attaches spend to each group, and writes up what it found. Two points matter when he reads the result: the analysis is based on a sample of transcripts, and costs are reported at list price. Smart reports are off by default and are turned on in the organization's settings.